A museum volunteer has 50 words of narration for a video, which is more than one 15-second Seedance 2.0 segment can hold. How many pieces does it become, and where do the cuts go?

For scripts that need more than 15 seconds of speech, the QuickDesign skill in anthropics/claude-plugins-community gives Claude two formulas:

```
total_seconds = ceil(total_words / 2)
segment_count = ceil(total_seconds / 15)
```

Fifty words come to 25 seconds of speech and therefore 2 segments. Claude is told to distribute the words at sentence or beat boundaries and never to cut mid-sentence, so the two parts may differ in length. Each segment then gets its own tight duration, computed as `ceil(words / 2)` from that segment's word count, bumped to 4 if lower and split again if it exceeds 15.